**Previewing a monorepo's frontend and API server in Claude Desktop**

A monorepo may keep its frontend in `apps/web` and its API in `server`, with different port needs: the frontend can move off port 3000 when it's busy, while the API must stay on 8080. The Code tab handles this with one entry per server. `cwd` points each entry at its folder, `autoPort` sets its port conflict behavior, and `env` adds environment variables. Both entries go in the `configurations` array of `.claude/launch.json`:

```json
"configurations": [
  { "name": "frontend", "runtimeExecutable": "npm", "runtimeArgs": ["run", "dev"], "cwd": "apps/web", "port": 3000, "autoPort": true },
  { "name": "api", "runtimeExecutable": "npm", "runtimeArgs": ["run", "start"], "cwd": "server", "port": 8080, "env": { "NODE_ENV": "development" }, "autoPort": false }
]
```